**Which tabs work for a read-only teammate?**

A stargazing-guide app has an internal console for its agents with five actions: add, edit, browse all, open one and view earlier revisions. A new copywriter will get read-only access, and the developer needs to know what to hide.

On Claude Models on Google Cloud (Anthropic managed), each action's route maps to one IAM permission:

| Action | Route | Permission |
| --- | --- | --- |
| Add | `POST /v1/agents` | `agents.create` |
| Edit | `POST /v1/agents/{agent_id}` | `agents.update` |
| Browse all | `GET /v1/agents` | `agents.list` |
| Open one | `GET /v1/agents/{agent_id}` | `agents.get` |
| Revisions | `GET /v1/agents/{agent_id}/versions` | `agents.get` |

With `roles/claude.viewer`, the copywriter can call the three GET routes only, so browsing, opening and viewing versions stay visible. Add and edit should be hidden, because they need `roles/claude.user` or `roles/claude.admin` and would otherwise return HTTP 403.